**What's the `caller` field on this `tool_use` block, and does it change how I reply?**

With programmatic tool calling on the Claude API, code running inside the `code_execution` tool can invoke your client tools. The resulting `tool_use` block comes from that code, not directly from Claude, and `caller` names the `code_execution` block responsible.

The response resembles a mixed turn in which a server tool is deferred, but here the code has already begun and is paused until your results arrive. Your reply is the usual user message containing only `tool_result` blocks, with one addition to the request: pass back the `id` from the response's `container` field. Doing so resumes the paused execution; no deferred tool is being started.